"A summary doesn't need the catalog search tool or the librarian persona," reasoned the developer of a public library's book-recommendation agent, who stripped both from the call that condenses long chats.

That call uses on-demand compaction, a Claude API beta (header `compact-2026-09-04`) that returns a signed summary block to stand in for earlier messages. It must carry the same system prompt and tools as the rest of the conversation. On a model with preserved thinking, a mismatch invalidates the thinking in any turns the application keeps. Including tools is harmless, since the summarization call reads their definitions and never runs one.

In Python, with `SYSTEM` holding the conversation's system prompt:

```python
summary = client.beta.messages.create(
    model="claude-opus-5-6",
    max_tokens=16000,
    system=SYSTEM,
    betas=["compact-2026-09-04"],
    messages=history,
    compaction={"type": "summarize"},
)
```

The agent's usual tool definitions belong in this request too.